**How end customers obtain zero data retention through a Claude Platform vendor**

A company that builds a product on Claude Platform and sells it to other businesses is a vendor, and those businesses are its end customers. Anthropic tells some vendors that their end customers must apply to Anthropic directly for zero data retention (ZDR) on Covered Models. In that arrangement the vendor sends each end customer an enrollment link, and the customer applies from it in the Verification Portal at portal.anthropic.com. Anthropic reviews every application, and a review can take several weeks.

Three things combine to make ZDR available. The vendor's Legacy ZDR arrangement is what provides ZDR. The Platform Zero Data Retention terms extend that arrangement to the Covered Models that the terms cover. Anthropic's approval then sets which end customers can use ZDR on those models.

The vendor's work has six steps. Steps 1 and 2, separating traffic and accepting the terms, happen once. Steps 3 to 6 repeat for every end customer: create a user profile, send the enrollment link, check for approval, and move the traffic.

Separating traffic means running two workspaces. One has ZDR and serves the end customers that Anthropic approved. The other has 30-day retention and serves everyone else. An end customer whose application is still waiting belongs to the second group, so all of their requests to the models that the terms cover go through the workspace with 30-day retention until Anthropic approves them.